**Moving cases into a "processing" folder**

*My usual ingest pattern moves each incoming file to a `processing/` prefix and stamps an owner on it. OK for Enterprise Frontier Safeguards cases?*

No. In Enterprise Frontier Safeguards (beta), Anthropic writes each new Safety Case to `review-cases/<id>.json` and later updates that file in place, for example at closing. Don't move or edit it, and don't delete it while `status.type` is `open`. When Anthropic can't find a valid file, it doesn't write a closed one.

Track ownership in your own system, keyed on the case ID. That ID starts with `rvc_`, such as `rvc_01Hq3Zt8KpWv5NcR2yLbXs7D`. It also names your response file under `review-responses/`, and the Safety Cases API uses it too.